A PHP developer maintaining a hotel's guest-messaging site finds a colleague's Python snippet that tries out an experimental Claude feature. The snippet calls `client.beta.messages.create`, and he wonders what the `beta` step means and how PHP spells it.

That step is the beta namespace, the part of each Claude client SDK for calling the Claude API with beta features enabled. Beta features are experimental ones that aren't part of the standard API yet. The spelling depends on the language:

| SDK language | Beta namespace |
| --- | --- |
| PHP | `$client->beta` |
| C#, Go | `client.Beta` |
| Java, Rust | `client.beta()` |
| Other SDKs, such as Python | `client.beta` |

He starts his call from `$client->beta`. If the hotel's Java booking service adopts the same feature, it writes `client.beta()` with parentheses, and a Go service writes `client.Beta` with a capital letter.